**`$.settings.read` and a hook's `{ value }` in Claude Code mods**

`$.settings.read` is the mods API call with which a Claude Code mod reads settings, and it runs `settings.read` hooks. If such a hook returns `{ value }`, the call resolves to that `value`. If the calling mod asked for a `key`, the call resolves to that key taken out of the `value`. For this reason the hook should return a whole object, not an array.

```javascript
on('settings.read', async ($, e, next) => {
  const read = await next(e)
  if (!read.value) return read
  return { value: { ...read.value } }
})
```